Backwards compatibility shaped how the Model Context Protocol (MCP) added a second elicitation mode. A client can name no mode at all in its declaration, and that declaration still counts as support for in-band form requests and nothing more:

```json
{"capabilities": {"elicitation": {}}}
```

This reading of the empty `elicitation` object as `form` mode only comes from proposal SEP-1036 (created 2025-07-22), which introduced the out-of-band `url` mode. The proposal is kept as a Final historical record and does not include protocol changes made afterward.